**Picking between Developer and Admin for a new Claude Console user on Claude Platform on AWS. Her IAM policy is tight, so does the role even matter?**

It matters, because some Claude Console pages bypass IAM action checks and a tight policy doesn't constrain her there. Both roles can see the organization's usage, cost, and rate limits on those pages. Admin adds more:

- It can see request metadata on the **Logs** page.
- An Admin session can change settings that sit outside IAM, such as spend limits for the organization and for each workspace.

So with the Admin role she could read that metadata and adjust spend limits in a session that spans the whole organization.